**Why am I asked to approve a tool call under `auto`?**

*I thought approval prompts only came up with `always_ask`. My Claude Managed Agents session uses `auto`, yet `ant beta:sessions connect` replaced my input line with "Allow tool call?".*

Both policies can lead to that prompt. In the terminal view of `ant beta:sessions connect` (ant CLI 1.32.0 or later), the input line switches to **Allow tool call?** whenever a tool call is waiting for your approval. Two situations produce that:

- The call is under an `always_ask` policy.
- The call is under `auto`, and the server reached no determination about it.

Yours is the second case. The server came to no decision on that call, so it is waiting for you to allow or deny it.